To fill the left rail of the Deal Desk app with sessions, participants in Anthropic's Claude Managed Agents workshop complete their first route handler, found in `app/api/sessions/route.ts`. Because the rail polls, no browser refresh is needed after the handler starts working. Two lines do the job: one fetches a page with a limit of 30, and the next sends `page.data` back to the browser in JSON form.

```ts
const page = await client.beta.sessions.list({ limit: 30 });
return Response.json(page.data);
```

This step is TODO 1, and the SDK method behind it is `client.beta.sessions.list()`.